**We're tuning Claude Opus 5 and copied the effort values from our older model. Is that fine, and are `low` and `medium` worth using on an Opus model?**

Replace the copied values by running a new effort sweep, meaning you test each level on your evals. Effort sets how many tokens the model spends, and Claude Opus 5 offers all five levels.

The default, `high`, is where to begin. Demanding coding and agentic work may call for `xhigh`, and `max` fits a task that justifies unconstrained token spending.

The two lower levels are well worth using. On Claude Opus 5, apply `low` and `medium` freely as your primary way to cut token cost and response time, anywhere your evals show that quality is maintained.